**Q: How far back does request ID access go in the Anthropic TypeScript SDK? I need it on normal responses and on streams.**

The two cases arrived in different releases of the Anthropic TypeScript SDK (`anthropic-sdk-typescript`), under slightly different names.

- Version 0.33.0 (2024-12-17) added the `._request_id` property to object responses. Note the leading underscore.
- Version 0.35.0 (2025-01-21) added a `.request_id` getter on streams, with no underscore. It also added `.withResponse()` on streams and beta message streaming helpers.
- Version 0.36.0 (2025-01-23) exposed a `response` property on streams as well.

To read request IDs from both object responses and streams, use 0.35.0 or later. The stream's `response` property requires 0.36.0 or later.